**My tunnel containers are up. Where do I click to have Claude actually use the private MCP server?**

You attach the server while creating a session in the Claude Console. MCP tunnels on Claude Platform are in research preview, and the steps are:

1. Open the Sessions page at `platform.claude.com/sessions` and click **Create session**.
2. In the **Agent** dropdown, pick **Create new agent**, name the agent, and keep the prefilled model.
3. Under **MCP servers**, click **MCP server** and select your tunnel.
4. Fill in **Subdomain** and **Path**. The quickstart's sample server uses `echo` and `mcp`, which correspond to `https://echo.<your-tunnel-domain>/mcp`.
5. Select an environment.
6. Click **Create session** to finish.